**What `query()` streams in the Claude Agent SDK**

`query()` in the Claude Agent SDK delivers a stream of messages while Claude works. The stream contains a system init message, assistant messages, user messages that carry tool results, and a final result message that reports the session outcome. TypeScript code consumes the stream with `for await (const message of query(...))`, and Python code uses `async for message in query(...)`. A loop that pushes every item into a list therefore collects all four kinds, including the user messages holding tool results.